**Sending a version string or beta values when updating a service account**

A request that updates a service account, a named non-human identity in an organization, can carry a version string such as `2026-10-21` and a list of beta values. The string goes in the `anthropic-version` header. The list, typed as an array of AnthropicBeta, goes in the `anthropic-beta` header. Neither one is mandatory, as both are marked optional on the Claude API's beta Update Service Account endpoint.